A prototype built on Claude impressed everyone at a regional bike-sharing company, and now the lead developer has to turn it into something real riders depend on. A weekend demo and a live service are far apart, and short snippets no longer answer his questions. He suspects that his kind of project is a common one and wants thorough guidance aimed at production.

The Claude Platform use case guides are written for this stage. They are in-depth production guides for building common use cases with Claude. Their overview page is here:

https://platform.claude.com/docs/en/about-claude/use-case-guides/overview

Starting from the overview, he checks whether a guide covers a use case like his and reads it before planning the launch. Depth and a focus on production are what he needs, and those two qualities define the use case guides.